Earlier work has to be in place before the operations and statistics content of a protocol is written with Anthropic's clinical-trial-protocol skill. When `waypoints/02_protocol_foundation.md` and `waypoints/03_protocol_intervention.md` cannot be found, Claude is instructed to report that required files are missing and ask that Phases 2 and 3 be completed. An unfinished Step 3 triggers a different message, one that prints the value of `step_3_status`. Both errors are defined in Step 4 of the skill, which the healthcare plugin in anthropics/healthcare provides.